Seeing the plan before an agent is generated is built into the way the Claude for commerce plugin for Claude Code creates new agents. A telecom developer who wants both a shopping agent for customers and a merchant agent for operations staff first answers questions about the company's stack, then has the plan played back. After that, both agents are scaffolded on the open-source blueprint's reference packages; choosing just one of them is also possible. The command that runs this sequence is `/scaffold-commerce-agent`.